A front-end developer for a fashion store is deciding how the chat panel should react to what arrives from the server. Some items look half finished, some look final, and the cart badge must stay correct.

The shopping agent runtime in Anthropic's commerce-agents repository (`shopping_agent_runtime`) yields typed events, and the types are listed in `commerce_common/streaming.py`. Three of them settle these questions. A `ui` event carries a validated, enriched payload. A `ui_partial` event carries the same component while its call is still streaming. A `cart_update` event carries the whole cart after a write.

The developer can show a component in progress from `ui_partial` events and treat the `ui` event as the validated version. Because `cart_update` holds the entire cart, the panel can replace what it displays without working out a difference.